A cost estimate that applies one fixed percentage to cached input will be wrong for some Claude models, because three rates exist. Claude Opus 4.7 bills 10% of its base input price, the rate for models outside two cheaper groups. Opus 5.5, Opus 5.6, Sonnet 5.5, and Sonnet 5.6 bill 5%, while Fable 5.1, Fable 5.2, Mythos 5.1, and Mythos 5.2 bill 2.5%. These percentages set the price of a prompt caching read, so the model has to be known before the figure is chosen.